Client-side compaction rewrites earlier turns, and it is probably the leading reason a Messages API integration must change under preserved thinking, which returns an error by default on affected models and accounts (every account on Claude Mythos 5.2 and Claude Fable 5.2, for example) when context before an encrypted thinking block is modified. The replacement can condense older turns into a summary, leave the latest turns verbatim, and prepare that summary in the background so the agent continues working. That feature is compaction, which is in beta. Developers on Amazon Bedrock, Google Cloud Vertex AI, or Microsoft Foundry should confirm availability.